Five separate handlers sit in a design sketch at a home appliance repair network: one each for a security sign-off being added, edited, confirmed, removed, and expiring by itself. The developer assumed Claude Platform would send five event types.

The Activity Feed of the Compliance API uses a single type, `org_security_control_attestation_updated`, for all five things that can happen to an attestation, the organization's recorded value for a security control on the Security posture page. The `action` field tells them apart, so one Python handler with a lookup is enough:

```python
LABELS = {
    "attested": "recorded by a person",
    "changed": "changed by a person",
    "renewed": "saved again by a person",
    "cleared": "cleared by a person",
    "lapsed": "ended automatically",
}

def label(activity):
    action = activity.get("action")
    return LABELS.get(action, action)
```

The fallback passes an unlisted `action` value through unchanged, which is how unfamiliar values should be treated.